**Pre-warming: order of requests and refresh interval**

Pre-warming on the Claude Messages API means sending a `max_tokens: 0` request that writes a system prompt or tool definitions to the prompt cache without generating output. The application makes this request at startup or on a scheduled interval, waits for it to complete, and only then sends real user requests. The entry is subject to the ordinary TTL, the lifetime of a cache entry. With the default 5-minute cache, staying warm takes a new pre-warm request at least every 5 minutes.